Fearing that Claude's working files will vanish overnight, the developer of a wedding-seating planner sends a dummy request every few minutes to keep the sandbox awake. Couples typically come back to their chart after several days.

The pings are unnecessary with the Claude API's code execution tool. Its container, the sandbox that holds Claude's files, is checkpointed after about 5 minutes of inactivity, and a request that sends the container's ID within 30 days of creation restores it. The planner only has to store the `id` from the response's `container` object and pass it in the top-level `container` parameter when the couple returns.

The real deadline is 30 days after creation. The `expires_at` timestamp in the `container` object is a shorter rolling value and doesn't report that limit, so the planner should record the creation date itself. A container that has expired can't be reused.